A newsletter-production app closes out each issue's job as soon as the agent looks quiet. Some of these close-outs fail with a 400 error. Others succeed but cut off work that was still under way.

The cause is an open workflow run. In Claude Managed Agents (beta), a session can be `idle`, waiting for input, while a workflow run is still open, so `idle` alone doesn't mean the work is done. Archiving, which blocks new events and keeps history, has two possible outcomes in that state: it might return a 400 error, or it might succeed and end the run.

Deal with the runs before archiving. Either send a `user.message` event asking the agent to stop its runs, or wait until each run has ended. A `user.interrupt` event doesn't end a run. Once the session is `idle`, archive it, for example in Python:

```python
client.beta.sessions.archive(session.id)
```